**I heard Access Transparency behaves differently once you provide EFS to your own customers. Is that only a direct Claude Platform thing, and does it hit every org we own?**

It is neither limited to one platform nor applied to every organization. When you offer Enterprise Frontier Safeguards (EFS) to your customers, different Access Transparency rules apply on Claude Platform, on Claude Models on Google Cloud (Anthropic managed), and on Claude Platform on AWS alike.

Those rules reach only the organization that carries your customers' traffic. Any other organization you run isn't subject to them. Access Transparency is the feature that gives you a record, as an `anthropic_access` event in the Compliance API Activity Feed, when someone at Anthropic views data that it covers.